An engineer's original CAD model must stay unmodified while the Claude for Manufacturing skill `design-space-explore` generates variants from it in Autodesk Fusion. The procedure begins by opening the base and saving it as new, then applies the changes, and ends with a confirmation that the base is untouched. Claude finds this sequence, needed at Step 4 and again at Step 7, in `reference/adapt-prior-model.md`.